**`thinking` and `tool_use` blocks share one deduction**

`thinking` blocks hold Claude's reasoning and `tool_use` blocks hold its tool calls, and both reduce a task budget. That budget is the Claude API's advisory token allowance for an agentic loop (beta header `task-budgets-2026-03-13`). Anthropic's example sets `task_budget: {type: "tokens", total: 100000}` with a single `bash` tool. The first assistant message contains thinking plus a call to run `cat package.json && npm audit --json`, totals 5,000 generated tokens, and stops with `stop_reason: "tool_use"`. The countdown then stands near 95,000.